An admin dashboard for a real-estate agency labels each uploaded brochure as permanent or temporary. The check compares the expiry field with `null`. It works for uploads from the new service but mislabels permanent brochures that come through an older one.

The difference comes from how each service calls Claude Platform's Files API. Through `client.files` in the TypeScript SDK with no beta header (version 0.119.0 or later), `expires_at` is `null` for a file with no expiry. Requests that still send the `files-api-2025-04-14` beta header get `expires_at` back only when an expiry is set, so for a permanent file the field is absent.

```typescript
// uploaded is the result of client.files.upload, no beta header
const permanent = uploaded.expires_at === null;
```

The Files API is out of beta, so the older service can be moved off the header. The `null` check then holds for both services.